# Two colleagues discuss a growing invoice schema

Priya maintains a service that extracts invoice data with Claude Opus 5.6 and JSON outputs, the Claude API feature that takes a schema in `output_config.format`. Tom wants to add sixty fields to it.

**Tom:** The schema is ordinary JSON Schema, so I assume anything valid will work.

**Priya:** Structured outputs support standard JSON Schema, but two conditions apply: a set of JSON Schema limitations, and complexity limits. Compare the new version against both before we merge it.

**Tom:** Suppose it passes. Does its size affect speed?

**Priya:** It can. The API compiles a JSON output schema first, and Claude runs only afterward. For a large schema, that step can add latency, so we should time some requests with the new version.

**Tom:** I also noticed our input token count is a little higher than the invoice text and our own prompt would suggest.

**Priya:** That is expected. Claude automatically gets one more system prompt, which explains the output format. It raises input tokens slightly, and it is priced like any system prompt that we write ourselves.

**Tom:** At least we only pay when the JSON matches.

**Priya:** We can't count on that. It is rare for Claude to be unable to match the schema, but when it happens we might be billed for the request.

**Tom:** Can I roll the new schema out to conversations that are already open?

**Priya:** Any thread that switches formats has its prompt cache invalidated, since changing `output_config.format` does that for the thread. Applying the new schema only to new conversations avoids it.